**My coding agent on the Claude API reads file after file, and all that output just sits in the conversation forever. What fits this?**

Tool result clearing fits it well. It is a strategy of context editing, a beta feature enabled with the header `context-management-2025-06-27`, and its type is `clear_tool_uses_20250919`. The strategy clears tool results once the conversation context grows beyond a threshold that you configure.

It is best suited to agentic workflows with heavy tool use, because older results such as file contents or search results are no longer needed after Claude has processed them. In the Python SDK, you can enable it with default settings by passing this argument to `client.beta.messages.create`, along with the beta header in `betas`:

```python
context_management={"edits": [{"type": "clear_tool_uses_20250919"}]}
```